**If I leave `inference_geo` out of an agent's config in Claude Managed Agents, it just uses global routing, right?**

Only if `"global"` happens to be your workspace's default. An agent whose model configuration has no `inference_geo` pin follows the workspace's default inference geo, and it does so on each request. The inference geo is the geography where model inference runs, either `"us"` or `"global"`.

So in a workspace with `default_inference_geo: "us"`, an unpinned agent's model requests run on US-based infrastructure. Workspaces migrated from the legacy global routing opt-out were given exactly that default. To stop an agent from depending on the workspace default, pin `inference_geo` in its model configuration.